What happens to a covered upload that exceeds the size limit is a choice in Inference hooks for Claude Enterprise (file checks in beta). Letting it pass sends no file frame to the AI security server, which opens a bypass: anyone can enlarge a file past the limit to avoid inspection. That is **Allow with no check**. Refusing it is **Block (default)**, which doesn't refuse in shadow mode or for files outside the rollout percentage. Both are picked under **Files over the limit**.